**How to compose and send a user message to a Managed Agents session on Amazon Bedrock**

These steps use the beta Managed Agents API on Amazon Bedrock.

1. **Pick the event variant.** The parameters that can be sent to a session form the union type `BetaManagedAgentsBedrockEventParams`, which has six variants. For a user message, use `BetaManagedAgentsBedrockUserMessageEventParams`. The union also includes `BetaManagedAgentsUserInterruptEventParams` and `BetaManagedAgentsUserToolConfirmationEventParams`.

2. **Choose the content blocks.** A content block in a user message has the type `BetaManagedAgentsBedrockUserContentBlock` and can be `text`, `image` or `document`.

3. **Supply images as base64.** The image source type, `BetaManagedAgentsBedrockImageSource`, has one variant only: `BetaManagedAgentsBase64ImageSource`.

4. **Supply documents as base64 or plain text.** `BetaManagedAgentsBedrockDocumentSource` is either `BetaManagedAgentsBase64DocumentSource` or `BetaManagedAgentsPlainTextDocumentSource`.

5. **Call Send Events.**

```
POST /anthropic/v1/sessions/{session_id}/events
```

6. **Expect an attempt to start the sandbox.** If the session has no sandbox running, the request tries to start it. Only a request made up entirely of `user.interrupt` events is exempt, so a request that carries a user message does make the attempt.

7. **Read the event in its server form.** Sendable events, as the server returns them, belong to a separate union, `BetaManagedAgentsBedrockInputEvent`. It also has six variants, including `BetaManagedAgentsBedrockUserMessageEvent`, `BetaManagedAgentsBedrockUserInterruptEvent` and `BetaManagedAgentsBedrockUserToolConfirmationEvent`.